The Prior Authorization Review Skill in the anthropics/healthcare GitHub repository checks CPT/HCPCS procedure codes differently from its other lookups. While providers, diagnosis codes and coverage policies are handled through MCP connectors, CPT/HCPCS validation uses WebFetch to reach the CMS Fee Schedule on the web. This check belongs to Intake & Assessment, the first of the skill's two subskills for reviewing a payer's prior authorization requests.